A backend developer's server answers every failed template request with the same homemade "something went wrong" message, so client authors cannot tell a typo from a crash. The Model Context Protocol (MCP), version 2026-07-28, says that servers exposing prompts (message templates) SHOULD return standard JSON-RPC errors for common failure cases.

Two codes cover three situations. An invalid prompt name gets `-32602` (Invalid params). Missing required arguments also get `-32602` (Invalid params). Internal errors get `-32603` (Internal error).

Suppose his server offers a prompt named `code_review` with a required argument `code`. A `prompts/get` request for `code_reveiw` names a prompt that does not exist, so `-32602` fits. A request for `code_review` that omits `code` also earns `-32602`. If the request is fine but the server itself fails while producing the prompt, `-32603` is the code to return.